A non-lawyer preparing a cease-and-desist letter is asked whether an attorney has reviewed it. If not, a one-page brief is generated to bring along, with the parties, rights asserted, infringing conduct, demand, posture, flagged risks, what could go wrong and questions for the attorney. Suggested starting points are a regulator's referral service (US state bar; SRA/Bar Standards Board in England & Wales; Law Society in Scotland, NI, Ireland, Canada and Australia) and rosters kept by the ABA IP section, state IP associations and, in the UK, CIPA/ITMA. This addition belongs to the pre-delivery gate of the ip-legal `cease-desist` skill in Anthropic's claude-for-legal repository.